**`ANTHROPIC_PROFILE`, `--profile` and the rest of the outranking list**

`ANTHROPIC_PROFILE` and the `--profile` flag outrank the Google Cloud settings in the `ant` CLI, as do `ANTHROPIC_API_KEY`, `ANTHROPIC_AUTH_TOKEN`, `--api-key-stdin`, `--auth-token-stdin` and the five variables of Anthropic's Workload Identity Federation. For `ant` to use Claude Models on Google Cloud (Anthropic managed), leave those three flags off the command and clear every variable:

```bash
unset ANTHROPIC_API_KEY ANTHROPIC_AUTH_TOKEN ANTHROPIC_PROFILE \
  ANTHROPIC_FEDERATION_RULE_ID ANTHROPIC_ORGANIZATION_ID \
  ANTHROPIC_SERVICE_ACCOUNT_ID ANTHROPIC_IDENTITY_TOKEN \
  ANTHROPIC_IDENTITY_TOKEN_FILE
```